The troubleshooting table in the Zoom plugin's SDK logs reference, part of Anthropic's knowledge-work-plugins repository, covers three media problems. No audio may stem from denied permission, and the solution is to request microphone permission before joining. No video has the same possible cause, solved by requesting camera permission before joining. Video that scales down may be due to a container that is too small, since 720p needs one of at least 1280x720.